**A simple eval of Claude in four steps**

A simple eval (evaluation) tests Claude on your own work and needs no complex infrastructure.

1. Gather 5-10 examples of a task you do regularly, such as emails, reports or analyses.
2. Create test prompts that would generate similar outputs, including the context you would naturally have.
3. Run the prompts and compare Claude's responses with your examples. Check whether the key information is captured, whether tone and style are appropriate, and what is missing or could improve.
4. Refine by adjusting prompts, adding examples that show what good looks like, or identifying where human review is essential.